A city planner types a broad question about housing policy and knows one search will not settle it; each answer will raise further questions. She wants to know whether Claude would run a single lookup or keep digging. In Research, the feature Anthropic introduced on April 15, 2025, Claude operates agentically, meaning it directs its own sequence of steps. It conducts multiple searches that build on each other and determines exactly what to investigate next. It explores different angles of the question automatically and works through open questions systematically. For the planner, this means she asks her question once with Research switched on, and Claude decides which follow-up searches to run rather than waiting for her to specify each one.